Lena maintains an internal helper for an events agency, running Claude on Google Cloud's Vertex AI. Planners often ask for several reminders in one sentence, and the function calls tend to arrive one reply at a time. She wants some way to hand Claude a single slot where it can list everything it needs done.

The batch tool pattern, taught in the Claude Academy course "Claude with Google Cloud's Vertex AI", gives her that. A batch tool is a special tool, defined by the developer, whose input is a list of other tool calls to execute. Lena writes a schema named `batch_tool` with an `invocations` array, and her code runs each entry. Claude can already put multiple tool use blocks in one message, but it often sends separate responses. The batch tool is openly a workaround that tricks Claude into making multiple tool calls at once.